**Which `system` and `tools` do live conversations get during the cleanup?**

*We're reworking our Claude Mythos 5.1 agent to be append-only after prefix check failures on the Claude API. Can I push the cleaned-up prompt and tool list to every session at once?*

Not to sessions already under way. Give each running conversation the same `system` and `tools` it had in its last successful request. With preserved thinking, the prefix check verifies that content before a thinking block hasn't changed since Claude produced it, and `system` and `tools` are among the things the 400 error can name as changed. Swapping them mid-conversation is itself such a change and can bring back the "bound to a different conversation" error. When a live session needs new information, send it as an update at the end.